Paying $2.92 USD rather than $6.63 USD for each passed attempt meant accepting more failures in Anthropic's October 2026 benchmark of 134 coding tasks on Claude Managed Agents. The cheaper setting passed 63.0% at $1.84 USD an attempt, the lowest on both counts among the reported configurations. The dearer one passed 72.1% at $4.78 USD, the highest on both. The gap was 9.1 points (95% interval 5.0 to 13.3) for 62% less cost (59% to 64%). Both were Claude Opus 5.5 alone, at `low` and `medium` effort respectively.